**Q: I'm new to connectors. With Cortellis CMC Intelligence in Claude, do I need to learn a query syntax, and will I be able to see where an answer came from?**

You can ask in ordinary language. According to its Claude marketplace listing, the Cortellis CMC Intelligence MCP connector lets users put natural language questions and returns accurate, referenced answers supported by authoritative regulatory sources. Referenced answers are therefore part of what the listing promises. One condition matters: the content that you reach is the content you have subscribed to and licensed. You can access that material and navigate complex guidance directly within Claude. The connector draws on Clarivate's human-curated global regulatory CMC content.